An admin at a marketing-copy platform signs in to Anthropic's portal to agree to the terms for offering safeguards to agency clients. She sees more than one terms card and wonders whether she needs one agreement for staff use and another for clients.

One acceptance handles both. The terms for Enterprise Frontier Safeguards (EFS) on Claude Platform are accepted in the Verification Portal at https://portal.anthropic.com, on the **Enterprise Frontier Safeguards** card under **Programs**. They cover the company's own use of EFS and its customers' use. Any other terms card belongs to separate terms.

Before accepting, she checks that the card mentions customers, and chooses **Customer use** when asked if it doesn't. After accepting the current terms, she follows the card's setup steps until they send her to the Claude Console.